"Use sources you control" is the output guardrail for non-promptable Claude Platform offerings that reply in sentences. It has two parts: Claude answers only from the builder's own content, and the product checks every reply against that content with citations before showing it. One request can't use both citations and structured outputs. Non-promptable here means that the product enforces limits on what end customers send, see, or both.